On the help desk, Ingrid has two tickets about brand-new servers that Claude Desktop reached without Windows's own SSH program, although both PCs have a current version of it. One user has a PuTTY key, and the other works on a locked-down machine.

With `sshTransport` unset or `auto`, Claude Desktop on Windows uses its built-in SSH client for an SSH remote session in both situations:

* The host's identity file in the app is a PuTTY `.ppk` file that the built-in client can read, such as a version 2 RSA key with no passphrase.
* The host asks for a password or a one-time code while a user waits, and Windows doesn't let the app start its sign-in helper.

For the second case, Ingrid allows `claude-ssh-askpass.exe`, `claude-ssh-broker.exe`, and `claude-ssh-proxy.exe` in application control by their publisher, `Anthropic, PBC`.